The nightly translation job for a travel app has started failing at sign-in. All the on-call engineer can see is a `401` with the words `Authentication failed`, and he is about to change settings one at a time until something works.

The job uses Workload Identity Federation, which exchanges an identity provider's JWT for an Anthropic token under a federation rule. The response hides the cause, but the Claude Console keeps it. The authentication history at https://platform.claude.com/keys/workload-identity?tab=history records a deny reason on each denied attempt's entry.

Two examples show how specific the reasons are. `match_subject_prefix` means that the JWT's `sub` claim failed the rule's `subject_prefix` matcher. `workspace_id_required` means that the rule spans multiple workspaces and the request named none. The engineer should find the entry for the failed run, read its reason, and fix that one setting.